# Troubleshooting Auto mode around the end of the built-in safety check

These entries apply to Claude Desktop on 3P with `inferenceProvider` set to `anthropic` (the Claude API). Claude Code's built-in safety check, which reviews Auto mode actions when the model provider doesn't, ends on February 16, 2027, at 10 AM Pacific Time (18:00 UTC).

**After the deadline, actions in Auto mode wait for approval or don't run.**
An action that needs a review and doesn't get one behaves this way once the built-in check has ended. Find out whether the provider reviews actions for the model in use. Follow "Test Auto mode checks on one device" from the step **Start a Code session in Auto mode**, and do the same for each model that users can select.

**The diagnostic report contains both a `verdict` line and a `no_verdict` line.**
This result isn't a pass. Passing requires a `verdict` line in the report and the absence of any `no_verdict` line.

**The results table says to check a gateway, but the deployment uses the Claude API.**
Read "gateway" as the proxy that you set with a base URL key, if you use one, and check that proxy.

**After the deadline, turns in Auto mode fail on some devices.**
Look at the installed version. Turns can fail on Claude Desktop versions earlier than 19.9903.1, so update those devices. Where you install Claude Code on SSH hosts yourself, those hosts get updated first.

**Allow Auto mode is off, yet a user still sees Auto mode.**
Turning off **Allow Auto mode** (`autoModeEnabled`) removes the mode from the Claude tab and the Code tab once the user quits and reopens Claude Desktop. Ask the user to do that.